Reviewing an agent that connects to third-party Model Context Protocol (MCP) servers, security engineer Nadia notices one server declaring its tool list good for a year. She asks whether the agent is now stuck with outdated tools.

MCP proposal SEP-2549 (Final, created 2026-04-09) names this risk: a misconfigured or malicious server could set an excessively long `ttlMs`, the freshness lifetime in milliseconds, causing clients to cache stale data longer than desired. It rates the risk as minimal because the value is a hint. Clients can ignore it, or re-fetch when they suspect changes, for example after an unexpected tool-call error saying the method was not found or the parameters were invalid.

The proposal says clients should handle unexpected TTL values gracefully, so Nadia has the agent call `tools/list` again after such errors, whatever time remains. The current MCP specification remains the authoritative reference.